**Unknown or unsupported scope error during Claude apps gateway sign-in**

A developer signing in to Claude apps gateway can hit an error from the identity provider (IdP) that a scope is unknown or unsupported. This happens when the IdP refuses a scope it doesn't recognize. Unless you override the list, the gateway uses four scopes: `openid profile email offline_access`. Work out which scopes the IdP accepts, keep `openid` among them because it is required, and write precisely that list into the `oidc.scopes` key of the gateway's `gateway.yaml` configuration.